An engineer at a travel agency has one afternoon to review a change that moved the booking helper into the main agent, and hundreds of run logs to choose from. She wants to know which ones could reveal damage to other areas. The fold step of Anthropic's single-agent-loop-kit, which covers replacing a subagent with a skill and tools in the main agent, names three groups of traces to open for effects on neighbouring domains. The first is tasks in domains that share a tool with the folded subagent, even if they passed. The second is any task that got worse. The third is any task listed under "Paths that changed" in the comparison that `compare.py` produces. These matter because the main agent, holding a newly gained lookup, can answer a neighbour's question itself from less information and stop delegating to the subagent still in place.